`shownCommand` is an object in the `failed` result of `claude plugin install --json` in Claude Code. It appears when the run displays a command declared by the marketplace and doesn't run it. Its fields include the command as displayed, the plugin it belongs to, and the command's `sha256`. Re-running with that hash accepts exactly that command:

```bash
claude plugin install <plugin> --accept-command <sha256>
```

The `--accept-command` flag requires Claude Code v2.1.271 or later. Use it from your own terminal, because it has no effect inside a Claude Code session.